Hye-jin is building an ordinary calling screen for a real estate agency's Windows app. She needs faces to appear in her windows, with no special effects and as little drawing code as possible.

The Canvas API path of the Zoom Video SDK for Windows fits this. She calls `GetVideoCanvas()` on an `IZoomVideoSDKUser`, which returns an `IZoomVideoSDKCanvas`, and then calls `subscribeWithView(HWND, aspect, resolution)` with her window's handle. The SDK renders directly to that window.

```cpp
IZoomVideoSDKCanvas* canvas = user->GetVideoCanvas();
canvas->subscribeWithView(hwnd, aspect, resolution);
```

The Zoom plugin's guide in anthropics/knowledge-work-plugins lists the pros of this path as best quality, no CPU overhead and automatic scaling, and recommends it for standard video conferencing UI, which is what Hye-jin is making.